`{"type": "enabled", "model": "..."}` is the value that switches on the `advisor` setting in an agent's `multiagent` block in Claude Managed Agents (beta). Those two fields, `type` and `model`, are all it takes. Once enabled, the session's primary thread can consult the named model in the middle of a turn for strategic guidance, for example to plan an approach, get past an obstacle, or review work before finishing, while still doing the work itself. The setting starts out disabled, and advisor models aren't available on Amazon Bedrock.